A theater's production tool shows a progress badge while an agent builds a lighting cue sheet. Grading updates arrive tagged with an identifier that the developer never created, and he needs to know where it comes from.

The cue sheet is an outcome in Claude Managed Agents (beta): a task and rubric sent as a `user.define_outcome` event. After it is sent, that event is echoed back on the session's event stream with two values assigned by the server, `outcome_id` and `processed_at`. Neither belongs in the event he sends.

His code reads the stream through `sessions.events.stream` or `.list`, finds the echoed `user.define_outcome`, and stores both values with the job. The grader's events, `span.outcome_evaluation_start`, `span.outcome_evaluation_ongoing` and `span.outcome_evaluation_end`, each include `outcome_id` as well, so the badge can match them to the right cue sheet.